Lucía's volunteer sign-up app worked yesterday, but today's attempt to publish a new version failed. She organizes beach cleanups and has no idea how to interpret a wall of build errors.

If the app is hosted with Ample Computer, a plugin in the Claude marketplace, Claude has two sources of information. It can read build logs and app logs, the records from building the app and from the app itself. In addition, the plugin's listing says that when a deploy fails, Ample Computer tells Claude three things: what went wrong, who needs to fix it and how. A deploy is the step of putting the code on the host so it can go online. Lucía doesn't have to decode the errors alone, because the explanation goes to Claude, which runs the hosting for her.